**Both env vars are set on our box. Which one wins in PHP and Ruby, and will it tell me?**

The key wins. With no credential passed in code and both `ANTHROPIC_API_KEY` and `ANTHROPIC_AUTH_TOKEN` set, the Anthropic PHP and Ruby SDKs for API version `2026-10-21` send the API key. The token is not kept on the client: PHP's `authToken` property is empty, and Ruby's `client.auth_token` is `nil`. You also get this warning:

```text
Anthropic: ANTHROPIC_API_KEY and ANTHROPIC_AUTH_TOKEN are both set. Using ANTHROPIC_API_KEY.
```

It appears once per process. PHP writes it with `error_log()`, which on a web server works out to once per request. Ruby sends it to standard error through `Kernel#warn`. Unsetting the variable you don't use stops it.